**Our pipeline adds a new server's range to the Claude IP allowlist and runs a smoke test seconds later. The update succeeds but the test is blocked. Bug?**

Probably timing. A successful write through the Admin API's IP allowlist endpoint (beta) saves the list, but the change can take up to 15 minutes to reach your traffic. That delay covers removals as well as additions, and in Claude Enterprise some connections take longer still. Build a wait into the pipeline before testing from the new range. Afterward, keep watching your applications for 403 responses: they point to an address you missed, which you then add with another update that includes every range the list should hold.